**Q: We deploy the same desktop-control agent on Google Cloud and on Amazon Bedrock. Can one computer use tool version serve both with Claude Haiku 5.5?**

Plan on a different one for each platform. On Claude Haiku 5.5, launched October 7, 2026, the older `computer_20250124` returns a 400 error, and its replacement depends on where the request goes:

| Platform | Use instead |
|---|---|
| Claude API | `computer_toolset_20260801` toolset |
| Google Cloud | `computer_toolset_20260801` toolset |
| Amazon Bedrock | `computer_20251124` |

Your Google Cloud deployment should use the `computer_toolset_20260801` toolset, and your Bedrock deployment should use `computer_20251124`. Remove `computer_20250124` from both when you move to Claude Haiku 5.5.